**Can I choose whether memory text comes back when listing? And does fetching a single memory need a flag to include it?**

You can choose, and a single fetch needs no flag. Memory list endpoints in Claude Managed Agents (beta) accept a `view` parameter with two values, `"basic"` and `"full"`. It controls whether the `content` field, the text of each memory document, is populated. Ask for `view: "full"` when you need the text in a listing, and `view: "basic"` when you don't.

Retrieving one memory (GetMemory) defaults to `view="full"`:

```
GET /v1/memory_stores/{memory_store_id}/memories/{memory_id}
```

One workable pattern is to list with `"basic"` to find the memory you want, then retrieve it by its `mem_...` ID to read the content.